**Q: What lead time does Anthropic need before my issuer switches to a new signing key?**

Allow at least 15 minutes. In Claude Platform's Workload Identity Federation, issuers in `discovery` or `explicit_url` mode have their JWKS (the published set of public signing keys) cached by Anthropic. A token signed with a brand-new key might be rejected for up to 1 minute while that cache refreshes. The safe sequence avoids the window:

1. Add the new key to the JWKS.
2. Wait 15 minutes or longer.
3. Let the identity provider begin signing tokens with the new key.
4. Remove the old key only after the tokens that it signed have expired.

Issuers in `inline` mode get no automatic refresh, so you must update their registered keys yourself.